**Q: My apiKeyHelper is failing in Claude Code, so I ran `/login` to get around it. Still broken. Why?**

Signing in won't help here. As long as the `apiKeyHelper` setting (the command Claude Code runs to get a key) is present, the helper's output outranks any saved login. Fix the helper instead. Copy the command configured in `apiKeyHelper` and run it directly in your shell to reproduce the failure. If it says your session has expired, re-authenticate with whichever provider issues the credential, for example by signing in to your SSO or secrets vault again. The command should end up printing only the key to stdout and exiting with code 0.